Every season, the developer of a homebrewing log renames the fields that Claude fills in from tasting notes. Out of curiosity, he asks whether last month's field list, or the notes themselves, are still kept somewhere after a call.

His app uses structured outputs on Claude Platform, where a JSON schema sent with the request sets the shape of Claude's response. Zero data retention (ZDR) eligibility for this feature is qualified. Prompts are not stored, and neither are Claude's outputs. The one cached item is the JSON schema, kept for up to 24 hours since its last use, so a field list unused for a month is past that window. Restrictions apply to Covered Models.

These same terms hold for strict tool use, which is enabled by setting `strict: true` on a tool.